Some tasks given to a Claude agent take much longer than the rest, and those slowest runs can be capped directly. A developer has two ways to enforce the cap, either with limits written into the application's code or with limits that the Claude API applies. In the Claude Cookbook's latency optimization notebook, bounding the slowest tasks this way is the lever called limiting the longest task.